# Postmortem: a second Summarizer agent appeared

**Background.** We manage Claude API resources as code with `ant apply`, a command in the `ant` CLI from version 1.30.0 onward. It syncs the API with files that declare agents, environments, skills, memory stores, deployments and vaults, and those files get the same review as our code.

**What happened.** One engineer applied `agents/summarizer.md` and committed the agent file but not `claude-lock.json`. A colleague cloned the repository and applied the same file. That lockfile is the record linking each file to the ID of the resource it produced, along with the organization and workspace. With no such record in the clone, the second run created a new agent when it should have found the existing one.

**The signal we missed.** The plan opened with this line:

```text
First apply  ./claude-lock.json does not exist yet and will be created
```

Below it came the first-run block naming the credentials (an API key from `ANTHROPIC_API_KEY`), host, organization and workspace, and the file was marked `create`. After approval, the output showed `created` with a fresh agent ID and wrote a new lockfile.

**Actions.**

1. Commit `claude-lock.json` together with the resource files, so that local and CI runs update the same resources.
2. Start the first apply of any project from the repository root, because the lockfile lands in the directory where the command runs.
3. Answer `n` if "First apply" shows up in a project that has been applied before.
4. Inspect before approving. Typing `d` at the interactive prompt lists the fields of each new resource and diffs each update field by field. The `--dry-run` flag prints that same detailed plan and quits with nothing changed.